If some colleagues still cannot see Claude in Outlook a day after their administrator selected Finish deployment on an uploaded manifest file, the delay is within the expected window. A manifest deployment of Claude for Outlook needs as long as 72 hours to reach everyone it was assigned to. Restarting Outlook is worth trying during that time, since people may have to do so before the add-in shows up.